**Why does Claude take so long when it clicks around my apps in Cowork? Is something misconfigured?**

Probably not. What you're watching is computer use, the beta feature in Claude Cowork and Claude Code that lets Claude click, type, and navigate your screen. Screen interaction is slower than a connector, which is a direct integration with a tool such as Gmail, Google Drive, Microsoft 365, or Slack. Whenever Claude has to go through the screen, the task takes longer. Pulling messages through a Slack connection takes seconds, for example, while navigating Slack on screen takes much longer and is more error-prone. Connect the tools you use most wherever you can, since Cowork uses an available connector before it turns to a browser or the screen.